# Decision guide: how much does a marketplace validation Warning matter?

Running `claude plugin validate` on a Claude Code `marketplace.json` sorts findings into Errors and Warnings. Warnings differ widely in consequence, so judge each by its effect.

**Fix it if your users are on Claude Desktop.** Claude Desktop refuses a marketplace named `org`, `org-provisioned`, or `unknown`. It also requires marketplace and plugin names of 128 characters or fewer, made of letters, digits, `.`, `_`, and `-`, with an alphanumeric first character. A marketplace name that fails gets the whole marketplace rejected, and a plugin name that fails gets that entry dropped. None of these Claude Desktop messages rises above a Warning.

**Fix it if you expected the setting to work.** An `Unknown field` Warning means Claude Code skips that key at load time, whether it sits at the top level, under `metadata`, in an entry, or under an entry's `relevance`. An entry's `relevance`, `metadata`, or `experimental` is likewise ignored when it isn't an object. These should hold, respectively, topic and signals, free-form content, and component declarations.

**Fix it if the version number misleads readers.** When a relative-path entry states one `version` and the plugin's `plugin.json` states another, installation follows `plugin.json`.

**Read the wording for hooks.** An entry's `hooks` field doesn't yet support the file-path or array form. The message `The file-path and array forms are not yet supported in a marketplace entry` is a Warning, except when it says the plugin won't load, in which case it is an Error.

**Fix it when the catalog is ready.** `Marketplace has no plugins defined` appears for an empty `plugins` array, and `No marketplace description provided` appears when `description` is missing. Both are Warnings rather than Errors. A description helps users understand what the marketplace offers.